**Justin Norden, MD**

Justin Norden, MD, is a physician and computer scientist who founded Qualified Health. His aim was to help health systems deploy AI safely and at scale across clinical and administrative operations. His previous company focused on algorithm safety and trust in high-risk environments and was acquired for autonomous vehicle applications. Anthropic's case study says that background shaped Qualified Health's approach of building infrastructure to monitor, validate and govern AI performance.